**Which skill in Store Manager for Horoshop edits products, and what can it change?**

That is `manage-catalog`. The Claude marketplace listing for Store Manager for Horoshop by MakeBox describes it as finding and editing Horoshop (Хорошоп) products and categories. It can create products, and it can change names, prices, old prices and discounts. Availability or stock per warehouse is editable too, as are images, stickers and SEO. The listing's rule for the whole plugin is that the seller approves every change. For a review that leaves the catalog untouched, the plugin has a separate skill, `check-catalog`.